Search result content blocks became available on Amazon Bedrock on November 21, 2025, and Anthropic specified that no beta header was required for them there. The update was about that one platform: developers who accessed Claude models through Amazon Bedrock could use this type of content block as of that date without adding a beta header.